**Checking streamed tool arguments when no helper does it**

Input that parses but breaks the tool's schema is handled no differently from input that is not JSON at all. That rule governs hand-written tool loops on the Claude API whose tools stream unbuffered input via `eager_input_streaming`. At the lowest level, a cURL or raw SSE (server-sent events) client takes two steps: a strict `JSON.parse` of the joined fragments, followed by validation. With the Python SDK, explicit type checks or a pydantic model perform the validation. With the TypeScript SDK, the call is `schema.safeParse(block.input)`.